A reviewer comparing platforms may look for the counterpart of Anthropic's zero data retention (ZDR) or HIPAA readiness on each one. Where Anthropic is the data processor, Anthropic's retention policy answers the question. Where the cloud provider processes the data, the answer sits in that platform's data retention and compliance policies. Claude accessed through Amazon Bedrock is in the second group.